At a travel-itinerary company serving tour operators, all storage lives in one Google Cloud project and model calls come from others. The team wants the operators' retained Claude prompts in a bucket it owns without breaking that layout, and is tempted to reuse its live project for the calls.

Enterprise Frontier Safeguards (EFS), in beta (Preview) on Claude models on Google Cloud (Google managed), allows the split. The buckets and the encryption key can be in the project that calls Claude or in a different one, and every project used must be linked in Anthropic's Verification Portal.

The live project should stay out of it, because a project that serves production traffic can have its requests refused during setup. If another of the company's Anthropic organizations uses a project, the team asks its Anthropic account team before linking it.